Replacing a customer-managed key (CMEK) on Claude Platform means replacing the workspace. A CMEK is the encryption key held in your own key management service, and once attached it can be neither detached nor swapped for another. To use a different key, create a new workspace with that key and move your traffic to it. Rotating key material within the existing key is the separate, supported case that needs no new workspace.